**Permission allowlisting for Agent Skills directories**

Permission allowlisting applies to agents that support Agent Skills and have a permission system gating file access. Such an agent should allowlist skill directories, so that the model can read bundled resources without triggering user confirmation prompts. If the directories are not allowlisted, each reference to a bundled script or reference file results in a permission dialog. That breaks the flow for skills that include resources beyond the `SKILL.md` file itself.